Hannah runs a Model Context Protocol (MCP) server for a logistics team, and its tools can return visual interfaces. So far she has announced this only in a README, which connecting software cannot act on.

SEP-2133, the MCP extensions proposal created 2025-01-21, puts the announcement in the handshake. A server lists the extensions it supports (optional additions beyond the core protocol) in `result.capabilities` of its `initialize` response:

```json
{
  "jsonrpc": "2.0",
  "id": 1,
  "result": {
    "protocolVersion": "2025-06-18",
    "capabilities": {
      "tools": {},
      "extensions": {
        "io.modelcontextprotocol/ui": {}
      }
    },
    "serverInfo": { "name": "ExampleServer", "version": "1.0.0" }
  }
}
```

The key `io.modelcontextprotocol/ui` identifies the UI extension, and the empty object means the server supplies no settings for it. The core `tools` capability appears alongside. The example uses protocol version `2025-06-18`, and since SEP-2133 preserves the design as accepted, Hannah should consult the current MCP specification for authoritative requirements.